**Rules for marketplaces that keep one entry per file**

Some Claude plugin marketplace repositories keep each entry in its own file, such as `.claude-plugin/plugins/<name>.json`. In that layout the filename must agree with the entry, so `plugins/<x>.json` needs `.name == "x"`, and a PR may not change the assembled `marketplace.json` directly. Both rules are limited to such per-file repos and are turned on by the `entries-dir` input. The `validate-plugins` GitHub action in anthropics/claude-plugins-community calls the filename match invariant I6 and the direct-edit ban invariant I7.